The error message in a `403 Forbidden` response is the place to look when an Admin API key is missing a scope. Claude Platform fails the call with that status if the endpoint needs a scope that the key lacks, and the message names the scopes that the endpoint accepts. Compare them with what your key holds. For an Enterprise Admin API key, a scope can't be added after creation.